A logistics company uses Claude through its AWS setup. Its developer has a script that registers shippers at `api.anthropic.com` and needs to know where the call goes in the AWS environment and whether the payload changes.

Claude Platform on AWS offers the same Create User Profile call, which registers an end customer and returns the ID to send on requests made for them. The address contains the AWS region:

```
https://aws-external-anthropic.$AWS_REGION.api.aws/v1/user_profiles
```

The path still ends in `/v1/user_profiles`. The header `anthropic-version: 2026-10-21` and the JSON body match the call to api.anthropic.com:

```json
{
  "external_user_details": {
    "account_status": "active",
    "country": "US",
    "entity_type": "business",
    "onboarded_at": "2024-11-02T08:15:00Z",
    "reference_id": "user_12345"
  },
  "metadata": {},
  "name": "Example User"
}
```

Authentication does change. The curl request is signed with AWS SigV4 in place of an Anthropic API key, and it adds an `anthropic-workspace-id` header.